Thinking block signatures are cryptographic signatures that the Claude API uses to verify that a thinking block is authentic. A thinking block holds the reasoning Claude generates when thinking is enabled. The signature matters in tool use: when an application posts tool results, it returns the thinking block that accompanied the tool request in full and unmodified, with the signature still attached.